**Will stored IDs still be valid after a customer links?**

Yes. If a developer's database already holds an ID such as `uprof_01HV9Z` for a customer, that ID stays the same when the customer connects their Claude organization through Linked billing (beta, Claude API), and the usage history recorded for it is unchanged too. The developer can therefore skip creating a new record, provided the current one hasn't been archived. The record in question is the user profile, which stands for the customer inside the developer's own organization.